**Q: Accord and satisfaction in the claude-for-legal claim-chart skill: legal basis and elements?**

The legal basis is split. The element templates of the claim-chart skill, in the litigation-legal plugin of Anthropic's claude-for-legal repository, rest this affirmative defense on UCC § 3-311 for negotiable instruments and on common law otherwise.

The baseline has four elements. There must be a bona fide dispute over an unliquidated or disputed claim. The parties must have agreed to settle that dispute. Performance must have been tendered in full satisfaction. Finally, the tender must have been accepted. As with the rest of the library, these elements are a baseline to confirm against the pattern instruction or statute that controls in the jurisdiction.